# Worked example: reading an agent's configuration from a thread listing on Amazon Bedrock

A developer lists the threads of a Claude Managed Agents session (beta) on Amazon Bedrock and wants to know how the agent on one thread is set up. This shortened excerpt uses values from Anthropic's sample response for List Session Threads:

```json
{
  "id": "sthr_011CZkZVWa6oJjw1rgXZpnBt",
  "type": "session_thread",
  "session_id": "sesn_011CZkZAtmR3yMPDzynEDxu7",
  "parent_thread_id": null,
  "status": "idle",
  "agent": {
    "id": "agent_011CZkYqphY8vELVzwCUpqiQ",
    "type": "agent",
    "name": "Researcher",
    "version": 1,
    "model": {
      "id": "us.anthropic.claude-sonnet-5-5",
      "effort": {"type": "low"},
      "inference_geo": "inference_geo",
      "speed": "standard"
    },
    "tools": [
      {
        "type": "agent_toolset_20260401",
        "configs": [],
        "default_config": {
          "enabled": true,
          "permission_policy": {"type": "always_ask"}
        }
      }
    ]
  }
}
```

**Telling the IDs apart.** Three prefixes appear: `sthr_` on the thread, `sesn_` on its session and `agent_` on the agent. The full thread object also has `created_at`, `updated_at`, `archived_at`, `stats` and `usage`, which the excerpt drops.

**Finding the model.** `agent.model` is an object, so the model name lives at `agent.model.id`, here `us.anthropic.claude-sonnet-5-5`. Effort is nested one level deeper, at `agent.model.effort.type`, with the value `low`. The remaining keys are `speed`, set to `"standard"`, and `inference_geo`.

**Checking the tools.** The single `tools` entry has the type `agent_toolset_20260401`. Its `configs` array is empty, and its `default_config` is enabled with a `permission_policy` of type `always_ask`.

**Fields left out of the excerpt.** The complete `agent` object also includes `description`, `system`, `skills` and `mcp_servers`. In the sample, the description is "A focused research subagent."